Raising read timeouts is step one of three when turning off streaming in self-hosted Claude Managed Agents. The read timeouts of the model gateway and of its proxies should match `limits.model_call_timeout`, which defaults to 20 minutes. This comes before switching to the `gateway` provider (needed only if another provider is in use) and before setting `inference.gateway.streaming` to `false`.